A developer who writes Agent SDK hook callbacks may want an action stopped whenever the callback fails, rather than have the action go ahead anyway. Claude Code 2.1.317 (November 3, 2026) introduced a way to ask for this. A failing callback blocks the action once the developer gives `onFailure` the value `"block"`, written as `onFailure: "block"`.